**Argument order across the `memory_versions` methods (Python)**

The `memory_versions` methods in the Python SDK don't share one signature. For a Claude Managed Agents memory store (beta), `list` takes the store ID as its first argument, with `memory_id` as a filter. Both `retrieve` and `redact` lead with the version ID and receive the store through the `memory_store_id` keyword.

```python
client.beta.memory_stores.memory_versions.list(store.id, memory_id=mem.id)
client.beta.memory_stores.memory_versions.retrieve(version_id, memory_store_id=store.id)
client.beta.memory_stores.memory_versions.redact(version_id, memory_store_id=store.id)
```

A memory version is the immutable snapshot written on each change to a memory.